**Q: Reviewing sentry-autofix's config, I don't see a Sentry access token in `.env`. I take it the token is deliberately kept somewhere else?**

Correct. In the sentry-autofix quickstart from anthropics/claude-quickstarts, no Sentry token goes into `.env`, a command-line argument, or the agent prompt. Claude Managed Agents sessions that a webhook starts need their own Sentry credential, and it is stored in an Anthropic vault. The setup script handles it:

```bash
./agents/setup.sh
```

That script runs `npm run sentry-login`, which prints a URL, obtains an OAuth grant with PKCE, and writes both the access token and the refresh token to the vault. The `SENTRY_CLIENT_SECRET` value in `.env` is a different thing: it is the secret Sentry signs webhook deliveries with.